**Q: I listed my MCP servers in `mcpServers`, yet my TypeScript Agent SDK agent also picks up servers from the project and from plugins. How do I stop that?**

Set `strictMcpConfig: true`. The option is `false` by default. When it's on, the session uses the MCP (Model Context Protocol) servers that you pass in `mcpServers` and ignores these other places:

- the project's `.mcp.json`
- user settings
- plugin-provided MCP servers
- claude.ai connectors

```typescript
import { query } from "@anthropic-ai/claude-agent-sdk";

const result = query({
  prompt: "Analyze this code",
  options: {
    mcpServers: myServers,
    strictMcpConfig: true,
  },
});
```

Because those four places are ignored, add any server from them that you still need to `mcpServers`.